Claude Tag, in a direct message (DM), reads the calendar, email and documents of the person it is talking with. That access lets Claude brief the person before each meeting and draft a recap of the week on Friday. The DM uses a Claude account of the person's own in the organization, and an Owner can turn DMs off for everyone.